Sometimes a client's position will not resolve, and a proxy holding might seem a way to proceed with portfolio analytics. Claude is not allowed to select that proxy, even when asked to pick, because such a request is different from the advisor naming the proxy. More broadly, a portfolio saved to the analytics platform may rest only on positions the advisor supplied. This ban on stand-in holdings is set by `/pre-meeting`, a skill in Anthropic's Claude for Financial Advisors plugin.